While a freelance web developer works in Claude Code, a sandboxed command reaches for a file outside its permitted area, and a question appears asking for his permission. He wants to understand what happened between the attempt and the question.

Anthropic Sandbox Runtime (srt), a beta research preview developed for Claude Code, does three things when a sandboxed process attempts to access a restricted resource:

1. It blocks the operation at the OS level, which returns an `EPERM` error.
2. It logs the violation, using mechanisms that are specific to the platform.
3. It notifies the user. In Claude Code, this triggers a permission prompt.

The prompt he saw is the third step. The attempt that caused it was blocked at the OS level.